**Do you need workers of your own on a self-hosted server?**

Someone who starts a self-hosted Claude Managed Agents server from the quickstart stack or the Kubernetes Helm charts already has an environment with workers, the processes that execute built-in tools such as `bash`. If those are enough, no further worker setup is needed. When more is required, the methods known from self-hosted sandboxes carry over, apart from any design that waits for a webhook, which this server never sends. The available tools are SDK workers and the `ant` CLI's `ant beta:worker` commands.